**Where the Claude Code base action declares its interface and launches Claude Code**

A contributor looking for the inputs, outputs or composite steps of the Claude Code base action (the `base-action` directory of anthropics/claude-code-action) will find them in the action definition, `action.yml`. Someone tracing how Claude Code gets run with its specified arguments should open the prompt preparation component, `src/index.ts`. These two files make up the list of core components in the architecture overview of the action's CLAUDE.md.